**Q: I already trusted my whole `~/code` folder in Claude Code, so every repo inside it should be trusted too, right? The plugin checked into one of them still won't load.**

Trusting a parent folder doesn't count here. A project-scope plugin is committed to the repository, so everyone who clones the repository receives it. Its content comes from the repo, not from you, so Claude Code applies the same trust check that it uses for project allow rules in `.claude/settings.json`. You have to accept the workspace trust dialog for the repository's own folder.

Running Claude Code with `-p` doesn't satisfy the check either. Accept the dialog for that specific folder, and the plugin can then load.